**Whose certificate authority wins?**

Kwame maintains an open-source project and tries to ship HTTPS inspection for Claude Code's sandbox in the repository's `.claude/settings.json`. Contributors report that nothing changes. He then adds the same setting to his personal file on his work laptop, and his employer's certificate authority is used in place of his.

Both results follow from how Claude Code treats `sandbox.network.tlsTerminate`, the experimental setting that makes the sandbox proxy terminate TLS. Its scope is user or managed, so a repository can't switch it on or supply a certificate authority. Each contributor who wants it sets it in `~/.claude/settings.json`.

When more than one honored source sets the key, Claude Code takes the value from the highest-precedence one:

1. Managed settings, which an organization deploys
2. The `--settings` flag
3. User settings

Kwame's employer sets the key in managed settings, and that value outranks his user settings.